# Checklist: four questions before adding a Claude Tag allow entry

Allowing a host sounds purely additive, yet it can break traffic that works today. Ask these questions before calling `POST /domains` on a Bundle in the Claude Tag API, which is in beta for Claude Enterprise organizations only. They assume an Anthropic-hosted environment, where Agent Proxy applies the entries.

```json
{
  "match": {"hosts": ["builds.example.com"]},
  "action": {"type": "allow"}
}
```

**Does anything write to this host?** The body above omits `methods`, so the entry covers `GET`, `HEAD` and `OPTIONS`. A `POST` that only the environment allowed is refused afterward, unless a credential or another allow entry matches it.

**Will the environment setting still act as a fallback?** For an unmatched request, the environment's network access setting normally decides. That stops being true for a host that an allow entry limits to some methods or paths, whichever precedence level holds the entry, and the request is refused. Entries for `*` and entries limited only by port leave the fallback in place.

**Does a Bundle credential already match these requests?** If so, skip the entry. A request matching both usually gets the credential, but in some channels, such as those with channel-only access, it can leave without one.

**Do the tools depend on an untouched connection?** Agent Proxy decrypts requests to the entry's hosts. Client certificates and certificate pinning break under decryption, so some tools can fail. On some Anthropic and GitHub hosts, `ghcr.io` among them, the proxy also strips an `Authorization` header that Claude sets itself.